4xx errors from the Claude API are, with one exception, not retryable. The non-retryable group is:

- 400 `invalid_request_error`
- 401 `authentication_error`
- 402 `billing_error`
- 403 `permission_error`
- 404 `not_found_error`
- 413 `request_too_large`

The exception is 429 `rate_limit_error`, which can be retried when it comes from too many requests. A 429 caused by a monthly spend cap is not retryable either.